A plugin's `.mcp.json`, in the examples of the plugin-dev mcp-integration skill for Claude Code, uses the names of Model Context Protocol (MCP) servers as its top-level keys. Each key holds settings such as `command`, `args` and `env`:

```json
{
  "database-tools": {
    "command": "${CLAUDE_PLUGIN_ROOT}/servers/db-server",
    "args": ["--config", "${CLAUDE_PLUGIN_ROOT}/config.json"],
    "env": {
      "DB_URL": "${DB_URL}"
    }
  }
}
```

In `plugin.json`, an entry of the same kind is not top-level. It is nested under the `mcpServers` field, which sits alongside the plugin's `name` and `version`.